PermissionRequest is a Claude Code hook event that fires when Claude would normally show a permission dialog. It intercepts the moment before the confirmation prompt appears, and the user's script decides whether to allow, deny or still ask the user. Anthropic suggests it for auto-approving test commands that run dozens of times per session, blocking write access to production configuration files, allowing reads on specific directories without prompts, and denying any command that matches a dangerous pattern.